**The `--env` option of `claude mcp add` at project scope**

In Claude Code, the `--env` option of `claude mcp add` saves an environment variable, such as an API key, in the same file as the command that starts the MCP server. With `--scope project`, that file is `.mcp.json` in the project's root folder. The team commits `.mcp.json`, so everyone who clones the repository can read whatever `--env` wrote there. For this reason, don't pass an API key with `--env` when you add an MCP server at project scope.